**Q: What does Grafana Labs actually use Claude for?**

Grafana Labs uses Claude, through the Claude Platform, to power Grafana Assistant, a multi-agent assistant for observability, which is the work of monitoring and understanding systems through their data. Anthropic's case study lists Grafana Labs as a medium-sized software company in North America. With the assistant, people work with their observability data by holding a natural language conversation. It is meant for teams at every experience level, from CTOs to junior Site Reliability Engineers (SREs).